A project coordinator for a group that helps remote villages get online is struggling to track field projects and to gather what similar efforts elsewhere have learned. He asks whether anyone in his field uses AI for this.

Colnodo does, according to its testimonial on Anthropic's Claude for Nonprofits page. The organization said it uses Claude to build a platform containing global information on Community-Centered Connectivity Initiatives. It also uses Claude to improve the monitoring of its projects and, in its words, "to take on much more than we were previously able to." Colnodo said it does all this while helping to bring internet access to rural communities in Colombia. Its first two uses match the coordinator's two needs: collecting information from around the world and keeping watch on projects.